**Forum thread: "Why did my effort change start failing?" (Claude Messages API)**

**marta_k:** My agent on Claude Opus 5.5 sends an empty-content `role: "system"` message after the assistant's reply to change the effort level. It worked for weeks. Yesterday I added a second system message with a text instruction directly after it, and now I get a 400.

**devon:** Alone, an effort-only message renders nothing at its position. It may open the array or follow any turn, as long as it lands after everything you already sent. Consecutive `system` messages are judged together, though. As soon as one has content, the whole run must satisfy the stricter placement rules.

**marta_k:** Which are?

**devon:** Content means `text`, `tool_addition` or `tool_removal` blocks. The run has to directly follow a `user` turn (`tool_result` turns count) or an `assistant` turn that ends in a server tool result. After it comes an `assistant` turn or the end of `messages`. It also can't split a `tool_use` block from its `tool_result`. Yours follows an ordinary assistant reply, so it fails. Move the instruction to after the next `user` turn.

**marta_k:** So an assistant turn that ends in a server tool result is open to anything?

**devon:** To `text` blocks, yes. That turn is paused, and `tool_addition` and `tool_removal` blocks (tool changes, currently in beta) are not accepted directly after it. Resume the turn, then put the tool change in the next `system` message.

**marta_k:** Moving the text fixed it. The effort-only message stayed where it was.